A landscaper planned a month of posts, spent three weeks on job sites, and has now lost track of what went out and what is left. He also doesn't want to start the plan from scratch. The worked example for the social-content-engine skill, in Anthropic's small-business plugin, shows a second run three weeks after the first. Claude opens the existing content calendar, the dated table of planned posts, before anything else and does not rebuild it. It then reports three things for the example's made-up HVAC company:

```
Since we last talked:
  Published:      6 posts (Jul 8 – Jul 25)
  Still queued:   2 posts (through Jul 29)
  Gap starting:   Jul 30
```

The first line covers what has been published, the second what is still queued, and the third the date from which nothing is planned. The earlier plan stays in place as the starting point.